Per-language `examples/` programs in the Anthropic SDK repositories show the exact syntax for each SDK, and they should be used in place of translating another language's example. The SDKs spell things differently: the beta agents namespace is `client.beta.agents` in Python, `client.beta().agents()` in Java, `client.Beta.Agents` in Go and `$client->beta->agents` in PHP. Refusal-fallback code is covered by these programs too, in every repository except the Rust one.